**Q: My event loop for Claude Managed Agents waits for the agent's final summary after each workflow run. Is that safe if a user has interrupted the session earlier?**

It can hang. In Managed Agents (beta), a workflow run that ends after a `user.interrupt` still sends `workflow_run.status_ended`, so your client does learn that the run finished. What might not come is the agent's turn on the ending notice, which is where your summary would be written.

Key the loop on `workflow_run.status_ended`, and then take one of two routes. Either send a `user.message` to get the agent to respond, or read the run's `result` yourself and report the outcome from it.